**Q: In Claude Code I want my agent to be able to spawn every subagent type except one or two. Do I have to enumerate all the allowed ones in `Agent(...)`?**

No. The `Agent(agent_type)` syntax in an agent's `tools` field works as an allowlist: something like `Agent(worker, researcher)` names the types the agent may spawn, and it applies only when that agent is the main thread started with `claude --agent`. Your goal is the reverse, blocking a few specific agents while leaving the rest available. For that, Claude Code has `permissions.deny`, and you should use it in place of the `Agent(agent_type)` list.